**`managed-agents-2026-04-01` and async tools**

`managed-agents-2026-04-01` is the beta header for Claude Managed Agents, including its async tools. Async tools are in beta, and they change where tool calls originate: the agent calls its tools from scripts. Permission policies remain in force under this arrangement. They apply to each call that a script makes, so a call that needs confirmation under the policy doesn't start until you allow it.